**`context_management` and `compaction` with thinking**

`context_management` and `compaction` each interact with the `thinking` setting of a Claude API request. Thinking block clearing, configured in `context_management`, needs thinking to be on and returns a 400 error when it is off. Compaction, whether requested through the `compaction` field or through a `compact_20260112` edit, involves a summary call. That call uses the same `thinking` configuration as the request, within `max_tokens`.